A supplier's invoice arrives at a construction subcontractor. The payables assistant has to work out what it says, who sent it, and which accounts and tax treatment apply.

Those steps match `arfiti-bill-processing`, a skill in the Arfiti plugin, which brings the Arfiti finance system into Claude. The skill takes one incoming vendor bill and processes it in Arfiti from start to finish, using the MCP tools only. It begins by reading the document. Next it finds the vendor, or delegates that step. It then chooses accounts and tax codes, drawing on sources that include the vendor's defaults and history. For a regular supplier, stored defaults and past records are among the inputs that guide the coding. The unit of work is a single bill, so the assistant's invoice is one complete job for the skill.